The Meeting SDK JWT is the token passed as `jwtToken` to `initSDK` in the Zoom Meeting SDK React Native wrapper, where it provides SDK authorization. On its lifetime, the Zoom plugin for Claude in Anthropic's knowledge-work-plugins repository gives one instruction: "Keep JWT short-lived and rotate aggressively." The rule is part of the plugin's security model for the wrapper, next to generating tokens server-side only.